An integration that lists Zoom webinars or changes a webinar's status will find a dedicated OAuth scope for each job in the Zoom plugin's granular scopes reference, in the anthropics/knowledge-work-plugins repository on GitHub. Each scope is given in a base form, an `:admin` form and a `:master` form. For the "Update webinar status" endpoint the base scope is `webinar:update:status`, and for the "List webinars" endpoint it is `webinar:read:list_webinars`.